A fantasy football advisor reads player news pages on game day. Its developer lumps four failures together as "network trouble" and can't tell which ones come from the app's own settings.

The Claude API's web fetch tool separates them into distinct `error_code` values:

* `url_not_accessible`: fetching the content failed with an HTTP error.
* `unavailable`: an internal error occurred.
* `too_many_requests`: a rate limit was exceeded.
* `max_uses_exceeded`: the maximum number of web fetch tool uses was exceeded.

The first pair distinguishes a failed page retrieval from an internal fault. The second pair distinguishes a rate limit from a usage cap, which the Messages API tool definition sets with `max_uses`:

```json
{ "type": "web_fetch_20250910", "name": "web_fetch", "max_uses": 5 }
```

All four come back in a 200 response, inside a `web_fetch_tool_result` block. Managed Agents includes web fetch without `max_uses`.